Claude Duet has limits on what it can reach during its research preview. It can't see all of your projects, and it can't see the files on your computer. Your work in Claude is readable to it, but Claude Duet can't change that work. Some connectors, Slack among them, work with limits in Claude Duet. Personal Finance isn't available in it.